**Recoloring the `/usage` bar and message labels in Claude Code**

Telling your messages from the assistant's in Claude Code is helped by the `You` and `Claude` speaker labels, whose colors come from the custom theme tokens `briefLabelYou` and `briefLabelClaude`. The bar in the `/usage` view has two parts with a token each: the filled part follows `rate_limit_fill` and the unfilled part follows `rate_limit_empty`. A theme file in `~/.claude/themes/` can override them:

```json
{
  "name": "Labels",
  "overrides": {
    "briefLabelYou": "ansi:cyanBright",
    "rate_limit_fill": "#50fa7b"
  }
}
```